**With betas I normally just stack every header I might need and let the server ignore the extras. Safe to do that for memory stores on Claude Platform on AWS?**

Not for this pair. A Claude Managed Agents memory store call that sends `managed-agents-2026-04-01` together with `agent-memory-2026-07-22` returns a 400 error. That holds on Claude Platform on AWS, on the Claude API, and on Claude Models on Google Cloud (Anthropic managed).

If your code sets beta headers explicitly, swap rather than stack: memory store calls on those three platforms carry `agent-memory-2026-07-22` in place of `managed-agents-2026-04-01`. Session endpoints, including attaching a store to a session, still use `managed-agents-2026-04-01`. Amazon Bedrock differs again, since memory store requests there use `managed-agents-2026-04-01` and shouldn't include `agent-memory-2026-07-22`. Memory stores are in beta on all four platforms.